A travel agency automates bookings in a desktop reservation client. Sometimes Claude clicks and types, receives only "OK" for each action, and then spends an entire extra API call asking to see the screen.

The computer use tool (`computer_toolset_20260801`) lets the application remove that delay. A batch action is a group of `tool_use` blocks returned in one response. When a batch doesn't end with `screenshot`, the application can capture the screen itself and add it as an extra `image` block on the batch's last `tool_result`:

```json
{
  "type": "tool_result",
  "tool_use_id": "toolu_01Ppr3sZ3TnE9m6VUu4RyH2K",
  "toolset_name": "computer",
  "content": [
    { "type": "text", "text": "OK" },
    {
      "type": "image",
      "source": {
        "type": "base64",
        "media_type": "image/png",
        "data": "iVBORw0KGgo..."
      }
    }
  ]
}
```

Claude then always receives the current state of the screen, which saves a round trip compared with waiting for Claude to request it.